**Finding user messages, interrupts and confirmations in a Managed Agents session**

A user's message in a Managed Agents session conversation is recorded as `user.message`, a pause that hands control back to the user as `user.interrupt`, an approval or denial of a pending tool execution as `user.tool_confirmation`, and a client's custom tool output as `user.custom_tool_result`. Together with `user.tool_result` and `user.define_outcome`, these make up the session event types that begin with `user.` in the Claude API's beta Managed Agents sessions. The set of event types also includes `system.message`.